**Three `kubectl patch` commands and what each one changes**

The second half of the move of self-hosted Claude Managed Agents sandboxes on GKE, from Agent Sandbox `v1alpha1` to `v1beta1`, consists of three patches with different targets.

**The empty merge patch** re-stores an object as `v1beta1`. It is applied to each sandbox, sandbox claim, sandbox template and sandbox warm pool in every namespace, after any other application that uses Agent Sandbox has migrated its own objects:

```bash
kubectl -n "$namespace" patch "$type" "$name" --type=merge -p '{}'
```

When a patch is refused, fix the cause. Keep repeating the full pass until each output line ends in `patched (no change)`.

**The status patch** records `v1beta1` as the only stored version of a custom resource definition (CRD):

```bash
kubectl patch crd sandboxes.agents.x-k8s.io --subresource=status \
  --type=merge -p '{"status":{"storedVersions":["v1beta1"]}}'
```

The same command is needed for `sandboxclaims.extensions.agents.x-k8s.io`, `sandboxtemplates.extensions.agents.x-k8s.io` and `sandboxwarmpools.extensions.agents.x-k8s.io`. Without these four patches, later GKE versions refuse new sandboxes. They must follow the empty patches, and Kubernetes won't confirm that they did: a missed object can be neither read nor deleted once `v1alpha1` is gone.

**The JSON patch** rewrites owner references, so that volumes and Secrets aren't left behind when a sandbox is deleted. Run it in each environment's namespace (here `cma`):

```bash
for object in $(kubectl -n cma get pvc,secrets,pods,services -o jsonpath='{range .items[?(@.metadata.ownerReferences[0].apiVersion=="agents.x-k8s.io/v1alpha1")]}{.kind}/{.metadata.name} {end}'); do
  kubectl -n cma patch "$object" --type=json -p '[{"op":"replace","path":"/metadata/ownerReferences/0/apiVersion","value":"agents.x-k8s.io/v1beta1"}]'
done
```

If an admission policy blocks the Secret edits, drop `secrets,` from the list. After that, whenever a sandbox from before the move is deleted, remove the Secrets whose names start with `<sandbox-name>-nonce`, or its session can't get a new sandbox.